A photo-archive agent has to select several thumbnails in a desktop file manager, but each click drops the previous selection. The developer's click method passes along the position and ignores everything else. It belongs to a driver built on `BetaAbstractComputerToolset20260801`, the beta computer use class in the Claude Python SDK, running `claude-opus-5-6`.

The missing piece is `input.text`. For `left_click`, it names a modifier to hold during the click, such as `"shift"`. The position arrives in `input.coordinate` as `[x, y]`, or as `None`, which means click at the cursor. Coordinates are pixel positions in the screenshot image that the driver returned.

```python
def left_click(
    self, context: BetaToolsetCallContext, input: BetaComputerLeftClickInput
) -> None:
    self.display.click(input.coordinate, input.text)
```

The method returns nothing, and Claude reads "Clicked." `self.display` is the developer's own wrapper around the desktop.